**Q: My coding assistant should use `low` effort for small edits and `max` for hard bugs within the same chat. Thinking is currently off and the Claude API rejects this. What do I change?**

Switch to adaptive thinking. Some Claude models limit effort while thinking is off through `"disabled"` or `"between_tools"`: `xhigh` and `max` return a 400 error, and so does changing `output_config.effort` between turns. Your design needs both of those things. Either omit the `thinking` field (`Thinking` in C# and Go) or send this:

```text
thinking: {"type": "adaptive"}
```

One trap lies in the error text, which ends with "or enable thinking". That phrase doesn't mean the `"enabled"` type. These models reject `"enabled"`, so sending it won't get the request through.